**Adding a system instruction after a Claude conversation has begun**

Suppose a conversation on the Claude Messages API is several turns old and a new instruction needs system-level weight. The API has a way to add it that leaves the prompt cache valid for everything earlier in the conversation. Directly after a user turn, insert a message whose role is `"system"`, then leave that message where it is on every subsequent request. Its authority equals that of the request's top-level `system` field. This feature is called a mid-conversation system message, and it works only on models that support it.